The "Prompt engineering" part of the Claude Academy course "Claude with Amazon Bedrock" opens with a lesson that is itself titled Prompt engineering. Four technique lessons follow: Being clear and direct, Being specific, Structure with XML tags and Providing examples. The part sits between the course's prompt evaluations part and its tool use part, and it closes with a quiz on prompt engineering.